Learners in Claude Academy's AI Fluency Framework Foundations course practice every AI Fluency competency on one multi-step project of their own choosing, which stays with them for the remainder of the course. Setting it up involves stating a vision, splitting the project into tasks, and writing a delegation plan that assigns work between learner and AI. That setup happens in the lesson right after "A closer look at Delegation," and it resembles the smaller planning exercise done there.